A conference organizer, Rashid, is commissioning a Zoom App that arranges panelists on a shared stage, and his attendees will join with windows of many sizes. His developer needs to know what the position numbers are measured against.

The stage uses immersive mode of the Zoom Apps SDK Layers API, which covers the entire meeting view and starts with `runRenderingContext({ view: 'immersive', defaultCutout: 'person' })` for background-removed cutouts. According to the Layers API reference in the partner-built Zoom plugin in Anthropic's knowledge-work-plugins repository, immersive coordinates are CSS pixels relative to the meeting canvas, with automatic scaling for different window sizes. Camera mode differs, using raw pixels relative to the `renderTarget` dimensions. The same reference adds that when the Zoom meeting window is resized in immersive mode, the app must move and resize participants and images, so the developer handles resizing too.